The maintainer of an open-source library wants a firm guarantee during release week: no Claude Code session should wrap up until the test suite has been run.

Hookify, a plugin in Anthropic's claude-plugins-official repository, has an example rule for this in its README, `require-tests-run`:

```markdown
---
name: require-tests-run
enabled: false
event: stop
action: block
conditions:
  - field: transcript
    operator: not_contains
    pattern: npm test|pytest|cargo test
---

**Tests not detected in transcript!**

Before stopping, please run tests to verify your changes work correctly.
```

`event: stop` triggers when Claude wants to stop. The `not_contains` operator means the transcript must not contain the pattern, and `action: block` then blocks Claude from stopping if no test commands appear in the session transcript. The example ships with `enabled: false`, and the README says to enable it only when strict enforcement is wanted. For release week she sets `enabled: true`.